Staff at a veterinary clinic chain find typing a verification code awkward, so their IT contractor, Sana, switches Claude's sign-in to one that happens in the web browser with no code. Out of habit she is about to register a return address that starts with `http://localhost`.

For the browser flow of Claude Desktop on 3P (third-party) with Microsoft Foundry, `localhost` is the wrong host. With `inferenceFoundryAuthFlow` set to `browser`, she opens **Authentication** on the Entra ID app registration, selects **Add a platform → Mobile and desktop applications**, and adds this redirect URI:

```
http://127.0.0.1/callback
```

The literal address `127.0.0.1` is required. Entra ID matches the scheme, host, and path exactly and ignores only the port, so `localhost` does not count as the same host even though people often treat the two as interchangeable.